**Does the Claude Managed Agents dispatcher on Kubernetes need a separate CA for TLS?**

No. One self-signed certificate acts as its own CA: the dispatcher serves it and the sandboxes trust it. Its name, in both the CN and `subjectAltName`, must be the Service address inside the namespace, which is `cma-dispatcher.cma.svc` for the namespace `cma`.

```sh
openssl req -x509 -newkey ec -pkeyopt ec_paramgen_curve:P-256 -nodes -days 825 \
  -subj "/CN=cma-dispatcher.cma.svc" \
  -addext "subjectAltName=DNS:cma-dispatcher.cma.svc" \
  -keyout tls.key -out tls.crt
kubectl -n cma create secret tls cma-dispatcher-tls --cert=tls.crt --key=tls.key \
  --dry-run=client -o yaml | kubectl apply -f -
kubectl -n cma create configmap cma-dispatcher-ca --from-file=ca.crt=tls.crt \
  --dry-run=client -o yaml | kubectl apply -f -
```

The TLS Secret `cma-dispatcher-tls` holds the certificate and key, and the ConfigMap `cma-dispatcher-ca` holds the certificate as `ca.crt`. Renew it before day 825.